A museum's audio guide developer tries out prompt wording many times a day against Claude on Amazon Bedrock. She is tired of editing a throwaway script for each attempt and would prefer one line in the terminal.

The `ant` CLI can send a message to Bedrock's `bedrock-runtime` endpoint. The AWS region is supplied through the `ANTHROPIC_BEDROCK_REGION` environment variable, set here in front of the command:

```bash
ANTHROPIC_BEDROCK_REGION=us-west-2 ant messages create \
  --model global.anthropic.claude-opus-5-6 \
  --max-tokens 1024 \
  --message '{role: user, content: "Hello, world"}'
```

The `global.` prefix in the `--model` value picks a global endpoint, which dynamically routes requests to regions with available capacity and has no pricing premium. The `--max-tokens` flag is set to 1024, and `--message` holds the role and content of the user's turn. To test a new exhibit prompt, she replaces the text in `content` and runs the command again.